**How do I check one telemetry destination's setup and whether deliveries to it are working?**

*I've got a telemetry destination in our Anthropic organization and I only want to look at that one. Is there a call for that?*

Yes. Send `GET /v1/organizations/telemetry_destinations/{destination_id}` to the Claude API, filling in the ID of the destination you care about. The operation is named Retrieve a Telemetry Destination, and the API reference lists it among the beta organization endpoints.

A single request gives you three things about that destination: how it is configured, what state it is in, and the results of the most recent deliveries to it. A telemetry destination is an OpenTelemetry (OTLP/HTTP) endpoint that receives your workspaces' spans.